The Admin API on Claude Platform on AWS covers workspaces, external keys for CMEK (customer-managed encryption keys), telemetry destinations, and the beta usage and cost analytics endpoints. Nothing else works there. In particular, it cannot manage members, workspace members, invites or API keys, and it cannot return rate-limit reports. Workspaces themselves are manageable, yet their membership endpoints are among the unavailable ones.